**Q: How do I give Claude Code more room for skill descriptions?**

Raise `skillListingBudgetFraction`. It sets the share of the context window available to the skill listing, which is the list of your skills and their descriptions that Claude sees each turn. The default is `0.01`, or 1% of the context window. This example doubles it:

```json
{
  "skillListingBudgetFraction": 0.02
}
```

The value is a fraction, so it must be a number above `0` and no higher than `1`. User, project, local, and managed settings files all accept it. A larger budget keeps more descriptions in view, which matters because Claude Code drops the descriptions of the least-used skills when the listing is over the cap. The price is more context consumed on each turn.